Unchecked guesses are what design review catches in a product requirements document (PRD). To find them first, a product manager compares the goals and non-goals with their own interview answers, verifies that each open question marked in the draft was really left unresolved, and corrects whatever they never decided. This pass matters for drafts written by Claude Cowork, which supplies a reasonable guess where the inputs leave a gap.